Before her team adds a new testing tool to Claude, Hannah, an engineering lead, likes to write down what each tool is made of and which outside service it talks to. This week the request is for something that supplies throwaway inboxes for checking the team's sign-up and password-reset emails.

The tool is Proxy Mail QA, a plugin in the Claude marketplace that offers test inboxes for sign-up, login-code, magic-link and password-reset emails. Among its included parts is a connector, the piece that links to the outside service. Its name is written Proxymail Qa, slightly differently from the plugin's own name, and it connects to `api.proxymail.qa`. Hannah can record both details in her notes: the connector is Proxymail Qa, and the host it reaches is `api.proxymail.qa`.